Renaming Claude's desktop actions isn't possible in the computer use toolset, since the version string determines what each member tool is called. That is why `computer_toolset_20260801` rejects a parameter that earlier tool versions used. The request must also avoid two neighbors in its `tools` array. One is an entry for the earlier `computer_20251124` version, and the other is any tool, including one of your own, that is named `computer`. The rejected parameter is `name`, and sending it produces an `invalid_request_error` from the Claude API.